Inference hooks have to be allowed for a Claude Enterprise organization as one step of their configuration. Allowing the feature goes together with setting up the AI security server, the HTTPS service, operated by the organization or its security vendor, that Anthropic calls for an allow or deny verdict before inference. Configuration needs the `organization:manage` permission in claude.ai, which only the Owner and Primary owner roles hold. The feature is not available on Amazon Bedrock or Google Cloud.